To view the trace of a Claude Managed Agents session, a developer builds a link from two values: the workspace of the API key and the session ID. When the key belongs to the Default workspace, the workspace part is the word `default`; otherwise it is the workspace ID. The trace URL is assembled in PHP like this:

```php
$workspace = 'default'; // use the workspace ID if the key is not in the Default workspace
$url = "https://platform.claude.com/workspaces/{$workspace}/agents/sessions/{$session->id}";
```